**Silent regeneration in the QuickDesign skill**

A silent regeneration is a retry that Claude runs without first interrupting the user. The QuickDesign skill, in the `quickdesign` plugin of anthropics/claude-plugins-community, tells Claude to try 1–2 of them when Nano Banana 2 (Gemini 2.5 Flash Image) output shows hand or wrist hallucinations, and to page the user after that. The skill's reasoning is that a regeneration at about 12 credits is cheap, while the user's attention is not.